An IT engineer at a logistics firm connected the Claude add-ins for Microsoft 365 through Amazon Bedrock. A dispatcher now reports that Claude in Word won't pull figures from the Excel workbook open beside it, although a friend at another company does this daily.

The connection method explains the difference. Working across Microsoft 365 apps, where Claude reads from one app and changes another in one conversation, is available only when the user signs in with a Claude account directly. It is not supported through Amazon Bedrock, Google Cloud Vertex AI, Microsoft Foundry, or an LLM gateway, so moving from Bedrock to any of those other routes won't help. To use the feature, the dispatcher needs a direct sign-in with a Claude account on a Pro, Max, Team, or Enterprise plan, and then the "Let Claude work across files" setting turned on in each add-in.